**Our Claude calls now go through a Google Cloud project on the Anthropic managed offering. I assume the `request-id` header is gone since Google sits in the middle?**

It's there. Claude Models on Google Cloud (Anthropic managed) is the Claude API, run by Anthropic and reached through your Google Cloud project, and its successful responses carry the `request-id` header. Look for it among the response headers under exactly that name.

Keep the condition in mind when you write code around it: the statement covers successful responses. If you record the value after each call, have that code tolerate a missing header on calls that fail, and don't make your error handling depend on it.